**Where do my forecast files go so Claude can use them?**

I've got a driver model, last quarter's assumptions memo and a headcount plan scattered around my laptop. What's the setup?

Make a working folder. Drag those three files, plus anything else the forecast needs, into a single folder on your machine. Then open the Claude desktop app and give Claude access to that folder.

The folder works in both directions. Claude reads its inputs from it, and it also saves its output there: the extended model, the scenario tabs and the memo are all written back to the same place. Once the run is done, look in that folder and you will find the results with the files you started from.